**Where a tool came from: MCP server or toolset**

Claude's OpenTelemetry tool spans can show which MCP server or toolset a tool belongs to. For an MCP tool, the server's name is recorded only when the Claude API emitted the span. For a Messages API request, it is taken from the `mcp_tool_use` block's `server_name` field. Look for it under `anthropic.mcp.server.name`. When a `tool_use` block carries a `toolset_name`, such as `computer`, the span reports that value in `anthropic.toolset.name`. A block without a `toolset_name` gives that attribute nothing to hold.